A crop-insurance quoting product needs four things from Claude: chat-style requests, uploaded field reports, large overnight batches, and an autonomous agent that runs calculations. The company pays for its infrastructure through AWS and controls access with IAM, and the developer doesn't want a second bill or a separate login scheme.

Claude Platform on AWS matches that setup. Launched on May 11, 2026, it brought the Claude API to Anthropic-managed infrastructure that is accessible through AWS. Requests went to native AWS endpoints, AWS handled billing, and IAM handled authentication.

Its coverage at launch maps onto the list. The full Messages API serves the chat requests, the Files API takes the field reports, and the Message Batches API handles the overnight work. Claude Managed Agents, Agent Skills, code execution, and tool use were also included, which covers the agent and its calculations.